Agents on the Claude Platform can remember from one session to the next through memory stores, which keep the memory files on the customer's own infrastructure. Teaching Claude an organization's procedures, expertise and best practices is done with Skills, available pre-built or in customizable form. For connecting Claude to tools and data, the platform relies on the open standard for AI integrations, the Model Context Protocol (MCP).